**Q: We have a few internal microservices and a couple of serverless functions. Am I right that the HTTP server type suits that kind of backend in a Claude Code plugin? Any habits we should adopt?**

Yes. The plugin-dev toolkit's reference on MCP (Model Context Protocol) server types names four use cases for HTTP servers: REST API backends, internal services, microservices and serverless functions. Your setup matches three of them.

The same reference gives five best practices for HTTP MCP servers. Use HTTPS for all connections, and store tokens in environment variables. Implement retry logic so that transient failures are retried, handle rate limiting, and set appropriate timeouts.